Cutting the number of required user interactions in a coding product leaves fewer chances to add details later, so those details have to arrive at the outset. Put the task, its intent, and any relevant constraints into the opening human message, worded clearly and accurately. Doing so can keep post-turn token usage low and let the model work with as much autonomy and intelligence as possible. Claude Opus 4.8 is the model this guidance targets: its greater autonomy compared with earlier models is why upfront specification helps maximize performance.